State artifacts, meaning the records an agent keeps of its state, deserve deliberate design when a Claude agent spans multiple sessions. The goal is fast context recovery: when a new session starts, the agent should be able to regain its context quickly from what was saved. For a worked, concrete approach on Claude Platform, look at the multisession pattern of the memory tool.